Aptus.AI - NextOS, a legal research plugin in the Claude marketplace, covers Italian and EU law in depth, according to its listing. The listing also claims in-depth coverage of Luxembourg, specifically for financial-market regulation. Beyond these, it reports legislation and regulatory sources from other jurisdictions, including France, the UK, the US, San Marino, Hong Kong and Singapore.